Sparing teams the management of complex agent infrastructure is the shared aim of capabilities such as secure identity management, memory, code interpretation, web automation, gateway and observability, as Anthropic's financial services guide presents them. These purpose-built services and tools handle dynamic agent workloads when agents are deployed in production, and they are offered as Amazon Bedrock AgentCore.